**We ignore every `completed` activity that meets a `null` attestation, since the response never shows those. Safe?**

One case needs a person right away. In the daily Security posture check (Compliance API), take a newest stored `attested`, `changed`, or `renewed` activity with `completed`. If its `created_at` is later than your first run for the organization (the `evaluated_at` of its first 200) and, on the first run that compares it, `attestation` is `null` and `status` is `failed` with a `current_value`, flag it for review with no wait. The Security posture page may be showing a failing check as Passed.

Outside that case the verdict is Expected, with nothing to compare, but only if `status` is neither `not_attested` nor `failed` with a `null` `current_value`.